**I bid painting jobs. Has any contractor actually used Claude on blueprints, and did it ever get something wrong?**

Yes on both counts, according to Lina Ochman of Anthropic, who described one case in her September 10, 2026 article about the Claude SMB Tour workshops. Tony Severino, a Chicago-area painting contractor who has run his own firm since 1984, has Claude read PDF blueprints floor by floor to help him prepare bids. On an early bid, he caught Claude using a floor-area multiplier instead of real wall measurements. Since then he asks Claude to "show me your work." Ochman offers his habit as an example of owners learning to validate AI results and not take them at face value.